**Which fields belong in a base64 image block for Claude, and how do I turn a downloaded JPEG into the right string?** *Python backend, and I've called the Messages API plenty for text.*

The block's `type` is `image`, and its `source` object has three fields: `type` set to `base64`, `media_type` naming the format, and `data` holding the encoded image. Fetch the bytes with `httpx2`, encode them with `base64.standard_b64encode`, and finish with `.decode("utf-8")` to get a string.

```python
import base64
import httpx2

image_url = "https://platform.claude.com/docs/images/vision-example.jpg"
image_data = base64.standard_b64encode(httpx2.get(image_url).content).decode("utf-8")

image_block = {
    "type": "image",
    "source": {"type": "base64", "media_type": "image/jpeg", "data": image_data},
}
```

Put `image_block` in the user message's `content` list alongside a text block. Besides `image/jpeg`, the Claude Messages API supports `image/png`, `image/gif`, and `image/webp`.